**Claude Tag declined to change its reply behavior**

You ask Claude Tag in a Slack channel to respond only when mentioned, and it declines because an Owner or a Claude Tag admin has locked the channel's settings. The way forward is to ask a person in one of those roles, who can make the change at https://claude.ai/admin-settings/claude-tag, the Claude Tag admin settings. The setting in question is **How Claude participates**. Besides a Slack request and the admin settings, the channel's Configure page is the other place where it is changed.